**Why a pre-change copy of Claude Desktop data needs protection**

Complete conversations and users' sign-ins end up in the copy that an administrator makes of Windows profile folders before swapping the app's package. Three safeguards follow from that content: encryption, restricted access, and deletion when there is no further need for the copy. Getting the data back out goes through the administrator's Anthropic representative. These rules govern the user data backup for Claude Desktop on third-party (3P).